Teams on AWS that want the full Claude Platform, with new features typically arriving on launch day, have an option that still uses their AWS account for access and billing. Their usage also counts toward AWS commitments. The option is Claude Managed Agents on Claude Platform on AWS, and under it the company that runs the service and processes the data is Anthropic.